**Can any Anthropic broker role open a deletion session on an EFS bucket?**

*The trust policies allow wildcards like `anthropic-storage-broker-*`. So any matching role could claim the removal identity and start deleting transcripts?*

A deny statement blocks that. In the Enterprise Frontier Safeguards (EFS) CloudFormation template for a customer-held Amazon S3 bucket, the transcripts and review roles each have an `OnlyNamedRolesMayRemove` statement restricting removal source identities, the session labels that carry grants to delete transcripts or review files. Only `anthropic-storage-broker-transcripts` can use `anthropic-efs-transcripts-removal`. For `anthropic-efs-review-removal`, the permitted roles are `anthropic-review-broker-cases` and `anthropic-review-broker-aws`.

Here is the transcripts version:

```yaml
- Sid: OnlyNamedRolesMayRemove
  Effect: Deny
  Principal: {"AWS": "*"}
  Action: sts:AssumeRole
  Condition:
    ArnNotEquals:
      aws:PrincipalArn: ["arn:aws:iam::804820989669:role/anthropic-storage-broker-transcripts"]
    StringEquals:
      sts:SourceIdentity: anthropic-efs-transcripts-removal
```